Un-flagged launches are where a product counsel loses the ones they needed to see, so the whole radar memo should be read rather than just its flagged entries. The reasoning rests on what the labels mean. A "skip" clears nothing, an "FYI" is no sign that a launch is fine, and "Needs review" only says that counsel should take a look. These labels route launches and do not amount to a legal review. Anthropic gives this warning in the README of Launch Radar, its launch-triage Managed Agent template in anthropics/claude-for-legal.